**Revoked, yet the session still gets answers**

An administrator revokes an agent's token at the authorization server, and the agent's open session continues to call the MCP server. This can happen, since revocation doesn't guarantee that a token stops working before it expires. The session also holds on to its token: servers reuse it until expiry is near, with one hour as the upper limit, and changes at the authorization server can go unnoticed until then. This is token behavior under workload authorization grants (beta) in self-hosted Claude Managed Agents.